Execution jitter is the deliberate delay that Claude Managed Agents (beta header `managed-agents-2026-04-01`) adds when a scheduled deployment fires, so that load is spread out. A scheduled deployment runs an agent on a cron schedule. The jitter is up to 15% of the interval between runs, with a floor of 5 seconds and a cap of 9 minutes. None of it shows in `schedule.upcoming_runs_at`, which lists the exact configured fire times. With an hourly schedule, a run can begin as much as 9 minutes late, so downstream deadlines must not treat the listed timestamp as the true start.